After a new product ships, its adoption can be seen in signups or trials, and the users who complete the key first action are captured by activation rate. Earned media hits count as media coverage; mentions, shares and an engagement spike count as social buzz; and usage of specific launched features counts as feature adoption. Together these form the product launch campaign metrics in campaign-plan, the skill behind `/campaign-plan` in Anthropic's marketing plugin.